A developer who wants to hand off a complex coding task to an AI model without leaving the terminal, and without giving up transparency or control over the work, needs a tool that runs on the command line. Anthropic's product for that need is Claude Code, which provides access to Claude models from inside the terminal itself.